**An empty comment field and an attached picture**

Chidi is adding an "Ask Claude" button to a property-inspection MCP App that renders in Claude. The button forwards whatever the inspector typed in a notes field, which is sometimes nothing, and he is considering adding a photo of the damage to the same message.

Messages sent with `app.sendMessage` should contain `text` blocks that aren't blank. Claude refuses a blank message, and it can refuse a message that contains any other kind of block. Chidi leaves the photo out and writes a fixed request sentence in his TypeScript view script, so the text is never empty. Here `app` is his connected `App` from `@modelcontextprotocol/ext-apps`:

```ts
const { isError } = await app.sendMessage({
  role: "user",
  content: [
    { type: "text", text: "Write a repair checklist for a kitchen ceiling with a water stain near the window." }
  ]
});
```

If the result has `isError: true`, his view treats the message as not accepted.